**Q: Does the email automation skill in Shopify Sales & CRO Skills - Automations.app only do abandoned-cart emails?**

It covers more than that. The `shopify-email-automations` skill in this Claude marketplace plugin plans four kinds of Shopify email flows: welcome flows, cart or checkout recovery flows, post-purchase flows, and win-back flows. Each plan is tailored to the merchant's storefront URL and consent rules. The skill deals with the working parts of a flow, including triggers (what starts it), eligibility (who enters it), delays between messages, exits (what takes someone out of it), and the email copy itself. Cart recovery is therefore one of several flow types that it plans.